A property-management software vendor wants to speed up onboarding. A developer suggests flagging each new business customer as qualifying for zero data retention (ZDR) at signup and doing the actual checking in a monthly batch.

On Claude Platform that flag is the eligibility mark on a user profile, stored in `policy_attestations`, and it is a statement to Anthropic. Setting it declares that the vendor has already established the end customer's eligibility in the way its terms require. When the terms call for records, the mark also declares that the vendor holds those records, and Anthropic might audit them.

The check therefore comes before the mark. When matching against Anthropic's eligibility list, the vendor records the list version's ID, the date, and the result for each end customer. It then marks the eligible ones with `POST /v1/user_profiles/{id}` under the `platform-efs-attestation-2026-11-05` beta.